**A conversation about lowering effort on a coding agent**

Priya had a proposal for the team's Claude-based agent, which reads a bug report, runs tools against the repository and returns a patch. "We lower the effort level, or move to a smaller model. Either could cut the wait."

"Which wait?" Tomas asked.

"Engineers want the finished patch. For an agent like that, it's usually the whole task's time."

"Then we measure time to last token, TTLT. It runs until the task is finished and includes every model call and every tool run, so timing one call to Claude won't do."

Priya agreed, and asked whether a better TTLT would settle it.

"Not alone. A smaller model or lower effort might be faster and also score lower on our eval. Before applying either, I want each one's score and time next to the current setup's."

"And if the smaller model scores a little lower?"

"That depends on the limit we chose. If we said no quality drop, we keep only changes that score at least as well as today, allowing for normal noise between runs. A gap inside that noise doesn't disqualify it. A real gap does. If we allow a drop instead, the faster, lower-scoring option stays on the list and we pick what to apply."

"The documentation agent has no eval yet. Can we try the same thing there?"

"We can time it, but quality can't be checked without an eval. The timings get labeled 'quality not checked', and the change stays a proposal."